**Decision guide: choosing a credential option in the SDK client for Claude Models on Google Cloud (Anthropic managed)**

The SDK client looks for credentials in a fixed order and stops at the first match: a token provider, then a Google credentials object, then Application Default Credentials (ADC). A fourth setting turns off the client's authentication header altogether. Python names come first below.

**Your own code produces access tokens.** Pass a token provider, meaning a function or token source that returns an access token. It is `token_provider` in Python, `bearerTokenProvider` in TypeScript, `GoogleCloudClientOptions.TokenProvider` in C#, `TokenSource` in Go, `.bearerTokenSupplier()` in Java, `tokenProvider` in PHP, and `Auth::token_provider()` in Rust. The client requests a token from it on every request, which leaves caching and refreshing to you. Go is different: its client caches the token until expiry.

**You already hold a Google credentials object.** Pass it as `credentials`, or as `googleAuth` in TypeScript, `GoogleCloudClientOptions.GoogleCredential` in C#, `.googleCredentials()` in Java, `googleCredentials` in PHP, `google_credentials` in Ruby, and `.auth(credentials)` in Rust. The Go SDK lacks this option.

**The environment already supplies a Google identity.** Pass neither option and let ADC provide the token.

**A proxy attaches the token for you.** Set `skip_auth`, spelled `skipAuth` in TypeScript and PHP, `SkipAuth` in Go, `.skipAuth()` in Java, `GoogleCloudClientOptions.SkipAuth` in C#, and `.auth(Auth::None)` in Rust. The client then omits the `Authorization` header. This setting can't be combined with the credential options above.